To save money on easy lines, a subtitle-localization tool routes some turns of a long session to a different Claude model. The session begins with a server-written summary, and the developer fears the other model will refuse it.

The summary is portable. A `compaction` block from on-demand compaction (Claude API beta `compact-2026-09-04`) is accepted on any model that supports the beta, with the beta header sent on each request that carries the block.

The reasoning in the turns kept after the block is a separate matter. A `thinking` block's `signature` records the model that produced it, and the kept turns' thinking verifies only on a model that can read it. A block the current model cannot read is dropped, not rejected, so a successful response does not show that the earlier reasoning was used. The tool should route to a model that reads those blocks when that reasoning matters.